Kenji is writing the token-checking code for a proxy in front of his hospital-supply company's ordering system, and he needs the exact values to trust. He has no hostname yet and assumes he can't get them until he does.

He can get them now. For a Claude Tag gateway, the service run between Claude and internal systems, an organization Owner or an admin with full Claude Tag management permission opens **Gateways** on the **Federated agent access** page and clicks **Connect a gateway**. The card **Set your gateway to accept these values** shows up as soon as the dialog opens and doesn't depend on the address. Copy its **Issuer**, **JWKS URL**, **Subject prefix** and **Control subject** rows. A further row, **Tenant ID for tokens**, is the organization ID carried in the token's `tenant` claim. Then click **Cancel**, since registration comes after deployment.